**What turning off the starting-mode setting leaves alone**

*I switched off Start new tasks in "Automatically approve" mode, so everyone is back to approving each Cowork step now, correct?*

No. On Team and Enterprise plans where Chat and Cowork are separate options, that setting governs only whether new chats and tasks can start in Automatically approve mode, where Claude works without stopping to ask about each step. Turning it off doesn't affect scheduled tasks or members who have already picked a mode, and members can still switch within any session.

Whether members can use the mode at all is a different setting in **Organization settings > Capabilities**: **Allow "Automatically approve" mode**. When that one is off, the mode doesn't appear in their selector.